**A remote work policy question answered from several tools**

Information about a company's remote work policy may sit in HR documents in SharePoint, in Outlook email discussions and in team guidelines kept in various places. Anthropic used this case on October 16, 2025, to show Claude gathering all three into a single detailed report. Such an answer reflects what the whole organization knows, beyond one user's own files, because Claude queries the company's connected data sources together. The feature is called enterprise search.